**Top-level `system` edits: what stays cached**

Editing the top-level `system` prompt between Claude API requests preserves one of the three prompt-cache tiers. Tool definitions render ahead of the system prompt, so the tools cache remains valid, while the system cache and the messages cache are both invalidated. Three other changes carry exactly this cost: altering `speed`, turning web search on or off, and turning citations on or off.